A travel-booking assistant's on-call channel lights up overnight. A home-made monitor found a review request from Anthropic marked finished with a blank explanation, and it paged someone with "response lost."

The monitor's logic draws too much from a blank. The company uses Enterprise Frontier Safeguards, a beta feature where Anthropic writes Safety Cases, which are requests to investigate a set of messages, into the customer's Case bucket. A Safety Case file with `status.type` of `closed` may carry `status.reason` as `null` even though Anthropic has the team's response. A `null` therefore doesn't show that anything was missed.

The developer should handle two branches. If `status.reason.type` is `responded`, receipt is confirmed. If `status.reason` is `null`, the file leaves the question unanswered, so the monitor should label it unknown. On Claude Platform, reading the Safety Case through the Safety Cases API supplies the reason.